**Q: I've worked on open-source projects where the real decisions happen in private maintainer chats. Does MCP allow that?**

Private channels exist on the Model Context Protocol (MCP) Discord server, but SEP-994 (created 2025-07-17) treats them as exceptions reserved for three purposes: security incidents such as CVEs and protocol vulnerabilities, people matters such as maintainer discussions and code of conduct cases, and coordination that needs an immediate, focused response.

Having those channels doesn't allow decisions to stay hidden. SEP-994 requires that all technical and governance decisions be documented publicly in GitHub. Even if maintainers coordinate privately on something urgent, a resulting technical or governance decision has to appear in the public record.